**Briefing: the Claude for Small Business update with 27 new integrations**

Anthropic's changelog entry titled "Claude for Small Business adds 27 integrations" reported an expansion of Claude for Small Business, a plugin for small business owners. The changelog files the entry under the product Claude, the feature Plugins and the department Operations.

*Integrations.* An integration here is a connection between Claude and a tool that an owner already uses. The update added 27 of them. Anthropic named six: Shopify, Xero, Gusto, Square, Stripe and Zapier. The figure of 27 counts the integrations that are new in this update, and the six named tools are examples from that group.

*Workflows.* With the update, Claude for Small Business includes 43 workflows. That figure is the number the plugin contains as of the announcement. Anthropic describes the workflows as taking Claude "from running the back office to growing the business," and says that they were built around what owners asked for on the spring tour.

*Events.* The announcement also said that two kinds of events would run through the fall: free workshops in 10 US cities, and partner webinars.

Three numbers summarize the announcement: 27 new integrations, 43 workflows in the plugin, and 10 US cities with free workshops.